**Q: With the Zoom Windows Meeting SDK I get a separate raw audio stream for every attendee, including people who dial in by phone, correct?**

Not for phone callers. `IZoomSDKAudioRawDataDelegate`, the interface that receives raw PCM audio, has two callbacks:

```cpp
void onOneWayAudioRawDataReceived(AudioRawData* data_, uint32_t node_id)
void onMixedAudioRawDataReceived(AudioRawData* data_)
```

The first delivers one participant's audio, with `node_id` indicating which user it came from, but the Zoom plugin's raw video capture guide notes that it excludes telephone participants. The second delivers the combined meeting audio, which is what you would hear in the meeting. Use the one-way callback for individual participants and the mixed callback for the meeting as a whole.